Measured results exist for the Claude API lever of re-running only failed tasks at higher effort, where a first pass uses a low `output_config.effort` level and tests or a checker identify the failures. In Anthropic's coding runs, the total came to a little over half the cost of running every task at the higher setting, and that total counted the failed cheap attempts. Pass rate matched the higher setting or slightly exceeded it. The figures are directional and need validation on each project.